**Q: `/mcp` in Claude Code reports `tools fetch failed` for a server built on MCP protocol revision 2026-07-28. Is there a known cause?**

There is one for older Claude Code versions. Before v2.1.302, the `/mcp` panel showed the status `tools fetch failed` for a Model Context Protocol server that used protocol revision 2026-07-28 and left any of these fields out of its replies:

- `resultType`
- `ttlMs`
- `cacheScope`

If your Claude Code is older than v2.1.302 and a server shows that status, update Claude Code.

This is separate from a server that connects and shows an empty tool list in `/mcp`. An empty list usually means the server lacks a required environment variable, such as an API key, which you pass with `--env KEY=value` on `claude mcp add`.